**Does streaming or tool use rule out the thread helper?**

An application that streams replies, needs structured output or runs a tool loop can still use Anthropic's SDK helper for message threads, the beta feature that lets requests to Claude carry only new messages. The helper can stream a turn, supports structured output, and can run a tool runner on its thread. Streamed turns must be read to the end or closed before the next one. Beyond the send method, the helper, present in releases such as TypeScript `@anthropic-ai/sdk` 1.2.0 and Ruby 2.2.0 or later, exposes `fork`, `params`, `append` and `update`.